"Is this role exempt?" takes two kinds of research: the applicable federal and state salary thresholds, and the duties test or tests that apply. The salary figures must be confirmed as current, because several states adjust them every year through indexing and several set different thresholds depending on employer size. That account comes from Anthropic's wage-hour-qa skill, which is part of the employment-legal plugin in the GitHub repository anthropics/claude-for-legal.